**Code review: credential masking committed to a project's Claude Code settings**

A pull request adds this to the project file `.claude/settings.json`, aiming to hide tokens from Claude Code's sandboxed commands. It has several faults:

```json
{
  "sandbox": {
    "credentials": {
      "envVars": [
        { "name": "npm-token", "mode": "deny", "injectHosts": ["api.github.com"] },
        { "name": "GITHUB_TOKEN", "mode": "mask" }
      ],
      "allowPlaintextInject": true
    }
  }
}
```

**Wrong file for a mask.** `sandbox.credentials.envVars` is allowed in any settings file, but Claude Code discards `mask` entries from this one and from `.claude/settings.local.json`. Move the `GITHUB_TOKEN` entry to user or managed settings. The arrays of all loaded scopes are merged, so the `deny` entry can stay here. If a variable ends up listed with both modes, `deny` wins.

**Invalid name.** A hyphen isn't permitted. Names start with a letter or underscore and use only letters, digits and underscores, as in `NPM_TOKEN`.

**Dead field.** `injectHosts` is a mask field. On a `deny` entry it is accepted and then ignored, so delete it.

**No path for substitution.** The real value replaces the masked one only inside the sandbox proxy, which requires `sandbox.network.tlsTerminate`, or `allowPlaintextInject` on a plain-HTTP test network.

**`allowPlaintextInject` doesn't belong.** This Boolean is read from user or managed settings only and defaults to `false`. Setting it to `true` extends substitution to plain HTTP, where the upstream identity is unverified and the credential travels in cleartext. Leave it off outside trusted test networks.

**Unrestricted hosts.** Without `injectHosts` on the `mask` entry, the proxy can substitute most variables' real values on requests to any allowed host. Add `"injectHosts": ["api.github.com"]` and allow that host in `sandbox.network.allowedDomains`. Ports play no part in the match, and IPv6 hosts are written compressed with no brackets, like `"::1"`.